**What the Usage & Cost Admin API is designed for**

Anthropic's Usage & Cost Admin API is built for historical analysis of Claude API usage and costs. It is not designed for real-time monitoring. Suitable jobs look back over a date range: tracking token consumption patterns, allocating expenses across teams by workspace, measuring cache efficiency, and producing executive summaries or budget reports for finance.